Picking between the two 5.6 models for a conversation already in progress depends on who wrote its `thinking` blocks. If the reasoning came from Claude Opus 5, Claude Haiku 5.5, Claude Sonnet 5.5, Claude Opus 5.5 or an earlier Opus, Sonnet or Haiku model, either Claude Sonnet 5.6 or Claude Opus 5.6 keeps it on the Claude API. If it came from Claude Mythos 5.2 or Claude Fable 5.2, or is moving up from Claude Sonnet 5.6, the reader to choose is Claude Opus 5.6. Direct observation of this is still pending.